**Q: I'm new to Claude Managed Agents. With async tools turned on, what exactly is frozen while an approval is pending, and who does the freezing for my own custom tools?**

One call is held, along with the code that needs its result. With async tools in Claude Managed Agents (beta, header `managed-agents-2026-04-01`), the agent calls tools from scripts. While one call awaits approval, the agent itself, its other scripts, and the same script's other calls can all continue, although the server can delay a call.

For a custom tool, the holding is your job. Keep the call in your own client until you decide to allow it. The rest of the session can carry on during that time as well.